**Timeline: the end of the "[Retiring] Intuit QuickBooks" connector in Claude**

The Claude marketplace carries a plugin listed as "[Retiring] Intuit QuickBooks". It is a connector, a link that lets Claude work with a user's QuickBooks account, and its listing announces that it is retiring in two steps.

**Until retirement.** The connector keeps working. People can still use it in Claude to send invoices, estimates and payment links. It also still retrieves information: reports, bills, customers, payroll and loan details.

**Dec 22, 2026.** The connector leaves the directory.

**January 2027.** The connector stops working. The listing names only the month for this step.

**What the listing asks users to do.** Anyone who wants to go on using QuickBooks in Claude is told to connect a different connector. The general choice is Intuit QuickBooks, a name that matches the old one apart from the "[Retiring]" label. Accountants are pointed to Intuit Accountant Suite [Beta] as their option. After connecting, users move their automations and skills over, and then disconnect the retiring connector.

The two dates mean different things and are easy to confuse. Dec 22, 2026 marks removal from the directory, while January 2027 marks the point at which the connector no longer functions.